**Q: Our private MCP server already works in claude.ai through a Claude Enterprise tunnel. I assume I can point the Messages API at that same tunnel?**

That assumption is wrong. An MCP tunnel, the link that lets Claude reach a Model Context Protocol (MCP) server inside your network, serves claude.ai when it's set up in Claude Enterprise. There it backs a custom connector for your organization's members. To use the same private server from the Messages API, set up a separate MCP tunnel on Claude Platform. Claude Managed Agents follows the same rule and also needs the Claude Platform tunnel. A team that wants both claude.ai access and API access to one server therefore sets up two tunnels, one in Claude Enterprise and one on Claude Platform.